`BetaMessageBatchNewParams`, `BetaMessageBatchNewParamsRequest` and `BetaMessageBatchNewParamsRequestParams` describe, from the outside in, a new beta Message Batch in the Claude Go SDK: the batch, one request within it, and that request's parameters. Message Batches execute Messages API requests asynchronously, and the beta variant lives on `client.Beta.Messages.Batches`. The family also includes `BetaMessageBatchGetParams` for fetching a batch, `BetaMessageBatchResultsParams` for retrieving its results, and `BetaMessageBatchSucceededResult` for a request that succeeded.

```go
batch, err = client.Beta.Messages.Batches.Get(ctx, batch.ID, anthropic.BetaMessageBatchGetParams{})
```